`browser_state` is the content block in which your application reports browser tabs when it answers calls from the Claude API's browser use tool (`browser_toolset_20260801`). Claude refers to each tab by its `tab_id`, and your application is the source of truth for which tabs exist. The block itself never reaches Claude. Instead, the API turns its `tabs` list, along with any download entries found in its `state_changes` field, into text, and that rendered text is what Claude reads.